`result.result.type` in the Anthropic Python SDK reports how one request in a Message Batches API batch ended. The Message Batches API is the Claude API's asynchronous route for Messages API requests, and the attribute takes one of four values. `"succeeded"` means a message is available, `"errored"` covers validation and server errors, `"canceled"` marks a canceled request, and `"expired"` means the request has to be resubmitted.

```python
for result in client.messages.batches.results(message_batch.id):
    print(result.custom_id, result.result.type)
```